# Order of operations: from profile to confusion test

The `infringement-triage` skill in the ip-legal plugin of Anthropic's claude-for-legal repository sets an order for Claude's work. This timeline follows a run that includes a trademark question.

**First, the profile.** Claude reads `~/.claude/plugins/config/claude-for-legal/ip-legal/CLAUDE.md` and extracts role, enforcement posture, registered-in and enforce-where jurisdictions, available integrations and decision posture. These sit under `## Who's using this`, `## Enforcement posture`, `## IP practice profile`, `## Available integrations` and `## Decision posture on subjective legal calls`, respectively.

**Second, the rights.** Claude asks which right is at issue and helps an unsure user sort it out. One set of facts can touch several rights. In the skill's illustration, a competitor's product uses the user's logo (trademark), is a near-copy of the user's product (possible patent, copyright on packaging, possible trade dress) and was launched by a former employee (trade secret). Each right then gets a separate triage, since factors, jurisdictional rules and remedies differ from one to another.

**Third, the intake.** Four questions are common to every mode. Posture establishes whether the user is potentially senior ("they're taking yours") or potentially accused. Jurisdiction defaults to US federal, and Claude flags the possibility of foreign law. Timing covers any running statute of limitations or laches clock. The last question collects evidence, such as a screenshot, a URL, a packaging photo, a code excerpt or an ex-employee contract.

**Fourth, a pause.** Claude is to hold off on the factors until the user has answered.

**Fifth, the test.** For trademark confusion, Claude uses the applicable circuit's multi-factor test and cites it: du Pont, Polaroid, Sleekcraft or another. The plugin's `clearance` skill holds the case citations and the logic for picking among them. Claude walks each factor and flags what cuts each way.